The synthesize-research skill, part of Anthropic's product-management plugin in the anthropics/knowledge-work-plugins GitHub repository, tells Claude how to extract observations from each user interview, meaning what the participant described doing, experiencing or feeling. Claude is to separate behaviors (what participants do) from attitudes (what they think or feel), record context such as when, where, with whom and how often, and flag workarounds. The skill calls workarounds "unmet needs in disguise."